**Surely the EFS card unlocks on a Legacy ZDR workspace once we have access?**

It doesn't. The Claude Console won't let you select the **Enterprise Frontier Safeguards** card for an existing workspace that is on **Legacy ZDR**, short for Legacy Zero Data Retention.

On Claude Models on Google Cloud (Anthropic managed), an organization with that arrangement makes a new workspace for Enterprise Frontier Safeguards (EFS, in beta) and picks the card while creating it. EFS then applies to every request to every model in the new workspace, so route only the intended traffic there.

One exception changes the plan: a company with both Legacy ZDR and a Business Associate Agreement (BAA) with Anthropic should use EFS in a new organization.